**Lab exercise: detect an exhausted advisor in Python**

*Background.* With the Claude API advisor tool (beta, server-side), the request's own model, called the executor, consults a more intelligent advisor model during generation. The outcome of a consultation is reported in an `advisor_tool_result` block. This lab uses a definition with both optional caps:

```python
advisor_tool = {
    "type": "advisor_20260301",
    "name": "advisor",
    "model": "claude-opus-5-5",
    "max_uses": 2,
    "max_tokens": 1500,
}
```

The caps measure different things. `max_uses` allows two consultations for the whole request. `max_tokens` allows 1,500 tokens of advisor output, thinking and text combined, on each individual call.

*Task.* Given a result block as a plain dictionary, return `True` when the request went over its consultation cap.

*Solution.*

```python
def uses_exceeded(block: dict) -> bool:
    return block["content"] == {
        "type": "advisor_tool_result_error",
        "error_code": "max_uses_exceeded",
    }
```

*Why it is written this way.* The block's `content` is a union, so its shape varies from one result to the next. The error object above is one member of that union, and it is the member that appears once `max_uses` is exceeded. Code that assumes `content` always holds advice will mishandle it.

*Follow-up.* Does the function also catch a call that ran into the 1,500-token limit?

*Answer.* It doesn't. Reaching `max_tokens` is signaled by `stop_reason: "max_tokens"` on the result block, which needs a separate check. The executor learns about the cut as well: a truncation note is appended to the advice that it sees.